**Q: We need a large finance dashboard covering P&L, balance sheet and KPIs, delivered as one Excel file. How would you structure that with Claude's Excel Skill?**

Generate it in pieces. For complex dashboards made with the `xlsx` Skill, the Claude Cookbook notebook "Claude Skills for financial applications" (October 15, 2025) gives three recommendations from its authors' testing:

1. Create multiple focused files instead of one complex file, for example `financial_pnl.xlsx`, `balance_sheet.xlsx` and `kpi_dashboard.xlsx`.
2. Use the pipeline pattern, meaning that files are created and enhanced sequentially.
3. Combine the files programmatically with pandas or openpyxl if needed.

The third step covers your single-file requirement: Claude produces the focused workbooks, and your Python code merges them. The notebook makes its Skills calls as beta requests to `claude-sonnet-5-5`.